**Decision guide: does this stack already hold data?**

Several maintenance choices for self-hosted Claude Managed Agents on Docker Compose (a development setup, not a production one) turn on whether you have an existing deployment with agents and sessions.

**`docker compose up` reports `required variable CMA_PG_USER is missing a value`.**
- On a brand-new install, put `CMA_PG_USER=cma_server` in `.env` and rerun `docker compose up --build -d`.
- During an upgrade of an existing stack, leave that line out and apply the upgrade fix for a missing `CMA_PG_USER`.

**The release archive contains no `compose` directory.**
- The archive is an earlier release, and the Compose quickstart commands won't fit it. Your Anthropic account team supplies the current one.
- If a deployment is already running, move it to the current release with the upgrade guide for self-hosted Claude Managed Agents.

**You want the stack off.**
- To keep your data, run `docker compose down --remove-orphans`. It deletes only the containers, leaving the database and the volumes with session files in place.
- To discard agents, sessions and their files permanently, remove the database first and the session volumes second:

```bash
docker compose down --remove-orphans -v
docker volume rm $(docker volume ls -q --filter label=cma-server.project=cma-server)
```

Those two commands assume the project name `cma-server`. If you chose your own Compose project name, export it as `COMPOSE_PROJECT_NAME` and substitute it for the `cma-server` that follows `project=`. Skipping either change risks deleting the data of a different stack.